Initializing a Base44 project, creating resources, and configuring entities, backend functions, realtime actors or AI agents are all done with the base44 command-line interface, which the Base44 plugin's listing in the Claude marketplace says is used for everything related to base44 projects. The skill in that plugin that covers this tool is named `base44-cli`.